A museum's software developer has two nearly identical lookup tools, one taking a catalog identifier and one taking a title. He would like a single tool that accepts either.

SEP-2106, a Model Context Protocol (MCP) proposal created on 2026-01-06 and now Final, allows JSON Schema 2020-12 composition keywords in `inputSchema`, the schema for a tool's arguments. Its `find_resource` example uses `oneOf` to offer two alternatives:

```json
{
  "name": "find_resource",
  "description": "Find a resource by ID or name",
  "inputSchema": {
    "type": "object",
    "oneOf": [
      {
        "properties": { "id": { "type": "string", "format": "uuid" } },
        "required": ["id"]
      },
      {
        "properties": { "name": { "type": "string", "minLength": 1 } },
        "required": ["name"]
      }
    ]
  }
}
```

One branch requires an `id` in UUID format, and the other requires a non-empty `name`. The top-level `"type": "object"` must stay, since tool arguments are always objects. Clients written before the SEP may fail to validate an `inputSchema` with keywords beyond `type`, `properties` and `required`, so he should consider which clients will connect.